Mei ran a two-week pilot at a logistics firm and wants a list of only the memory stores made during those weeks. The `anthropic_beta_bedrock_memory_stores` data source in the Anthropic Terraform provider, which is in public beta, filters by creation time with two optional String arguments. `created_at_gte` returns only memory stores created at or after the given time, inclusive. `created_at_lte` returns only memory stores created at or before the given time. Setting both gives her a window.

```hcl
variable "pilot_start" {
  type = string
}

variable "pilot_end" {
  type = string
}

data "anthropic_beta_bedrock_memory_stores" "pilot" {
  created_at_gte = var.pilot_start
  created_at_lte = var.pilot_end
}
```

A store created exactly at the start time or exactly at the end time falls inside the window. Each argument is optional, so Mei could set only `created_at_gte` to see everything from the start of the pilot onward.